"Record workflow" is an option in the classic side panel of Claude in Chrome, the extension for paid plan users, and it creates a shortcut (a saved, repeatable workflow) by demonstration. The user clicks the cursor icon in the menu bar, or types / in the chat bar and selects "Record workflow". They then perform the task, clicking, typing and narrating, while Claude watches the screen and listens. At the end, Claude generates a shortcut with a name, a prompt describing what was done, and the starting URL.